Evidence about a defect sits in four systems, and nobody looks at them together. That is the explanation one Claude for Manufacturing skill gives for why it takes so long to get from "we found a bad part" to "we fixed the reason," a stretch of work it characterizes as both slow and expert. The skill written to cover this gap is root-cause-capa, whose name joins root cause analysis with CAPA, or corrective and preventive action.